To bring content from several apps into one Claude-made Home Screen widget, a scheduled task is the means, because the widget itself is limited to a single connected app (a connector). Following each service's terms, limits on automated access included, falls to the user. These rules cover custom widgets, which Claude for iOS offers in beta on the Pro, Max, and Ultra plans.